**Reacting to notifications that a mod raises in Claude Code**

A mod in Claude Code can raise its own notification with `$.ui.notify`. To run a shell command only for those, configure a `Notification` hook in a settings file and set its matcher to `plugin_notification`. Expect the `title` the hook gets to be whatever the mod chose, falling back to the mod's name when it chose none. Leaving the matcher empty would catch these too, together with every other notification type.